The Software License Agreement: Claude Managed Agents Server applies to the server software of self-hosted Claude Managed Agents. That server serves the API, runs the agent loop, and stores agents, sessions, and session history on your infrastructure. You can read the agreement at https://www.anthropic.com/legal/self-hosted-managed-agents-license.